An integrations developer, Olu, has a ready-made token for a remote tool server that expects a custom word in front of the token in its authorization header. He asks whether a hosted agent's secret store can send that word.

According to the README of the Sentry triage quickstart in anthropics/claude-quickstarts, it cannot. The Claude Managed Agents vault presents every MCP credential the same way, whether its type is `mcp_oauth` or `static_bearer`:

```
Authorization: Bearer <token>
```

Neither credential type has a field for a different scheme, so switching from one type to the other would not help Olu. The README documents the problem for Sentry, whose hosted MCP server takes organization-issued tokens only as `Authorization: Sentry-Bearer <token>`. It adds that the same gap applies to any MCP server that uses a non-`Bearer` scheme for pre-issued tokens.